An economics lecturer has added a blockchain data tool to Claude for a class demonstration and is now looking at an empty message box. He wonders whether he needs special syntax or can write a normal sentence.

A normal sentence is what the Allium connector's marketplace listing suggests. Allium is a connector for querying and analyzing blockchain data in Claude, and its listing gives three sample requests:

- "Compare DEX volume across chains this month"
- "Show this wallet's holdings and P&L"
- "Chart ETH's price over the last 90 days"

A DEX is a decentralized exchange, and P&L means profit and loss. The samples span a comparison across chains, a look at one wallet, and a price chart over time. The lecturer could open class with the third exactly as written.